**Q: One worry I have with our Claude plugin marketplace: someone deletes their repo or force-pushes, and our pinned commit no longer exists. No PR would touch that entry, so how would we find out?**

Run the `validate-plugins` action from anthropics/claude-plugins-community on a schedule for nightly drift detection. Setting `validate-all-external: "true"` makes step 30, which clones and validates external plugins, scan all external entries instead of only changed ones. That catches external repos that were deleted or force-pushed past their pinned SHA. The README's nightly example also sets `skip-local-folders: "true"`, which disables the in-repo folder checks, and triggers on the cron schedule `'23 7 * * *'` and on `workflow_dispatch`.

```yaml
      - uses: anthropics/claude-plugins-community/.github/actions/validate-plugins@<PINNED-SHA>
        with:
          validate-all-external: "true"
          skip-local-folders: "true"
```